**How to complete a first team deployment of Claude Gateway with Terraform**

These steps apply to the Claude Gateway Terraform module for Cloud Run, found at `examples/gateway/gcp/terraform` in the anthropics/claude-code repository. The repository presents it as a working example to adapt, not a supported production deployment.

**1. Put state in a remote backend.** The module's README recommends this for teams, so that Terraform state is shared, locked and kept out of git. State holds secrets and must never be committed. The example uses a `gcs` backend:

```hcl
# backend.tf
terraform {
  backend "gcs" {
    bucket = "<your-tf-state-bucket>"
    prefix = "claude-gateway/cloudrun"
  }
}
```

**2. Read the outputs after the deploy.** Two values are needed, the service URL and the OAuth redirect URI:

```bash
terraform output service_url
terraform output oauth_redirect_uri
```

**3. Register the redirect URI.** Add the `oauth_redirect_uri` value to the Google OAuth client.

**4. Check `public_url`.** The `public_url` setting in `../gateway.yaml`, the gateway's config file, has to match the host. It is left at its placeholder for the first apply, then set to the `run.app` URL from `service_url` or to a load balancer hostname, followed by a re-apply.

**5. Complete the OAuth bootstrap from a network that can reach the service.** Ingress is internal-only by default. In a greenfield trial with no private-access networking, do this from inside the VPC, for instance with a browser proxied through an in-VPC VM by an SSH SOCKS tunnel over IAP (Identity-Aware Proxy).